Every morning, Viktor's property-management agent starts without yesterday's context, so he pastes a text file of tenant repair notes into its first message. He runs the agent on Claude Managed Agents from Python and wants something built in for retaining such notes.

Claude Managed Agents Memory is the feature that fits. The Anthropic Python SDK added it as a public beta in version 0.97.0, released on 2026-04-23. A related beta header, `agent-memory-2026-07-22`, was added in version 0.116.0 on 2026-07-02.

Viktor needs at least 0.97.0 for the Memory public beta, and at least 0.116.0 if his code relies on the SDK knowing the `agent-memory-2026-07-22` header. He copies the header value exactly: the date in its name is 2026-07-22, although the SDK release that added it came out on 2026-07-02.